A developer at a bicycle rental company has his ticket-sorting code running on an internal server. It calls the Claude API and labels intents correctly. He then configures the hosted help desk to notify that code about tickets, and no notification ever arrives, because the server cannot be reached from outside the company network.

He has met the drawback of push-based Claude ticket routing. In the push-based approach, the support ticket system triggers the routing service by sending it a webhook event, so the service needs to expose a public endpoint to receive those events.

He has two options. He can expose a public endpoint and keep the push-based design, which is the more web-scalable one. Or he can switch to the pull-based approach, where his code fetches the latest tickets on a schedule and routes them at pull time.